Outliers, unusual patterns and potential fraud in trial data can be looked for remotely, using statistical methods. The reviewer examines electronic case report form (eCRF) data in real time, assessing its quality, consistency and patterns, and concentrates on key data points in keeping with a risk-based approach. In the clinical-trial-protocol skill that Anthropic publishes in the `anthropics/life-sciences` GitHub repository, this activity is called central monitoring.